`hs_email_open`, the field that records a contact's email opens, is cumulative, according to a warning in the lead-triage skill of Anthropic's Small Business plugin. Because the count keeps old activity, opens from a year-old campaign can make a cold lead look hot and inflate its engagement score. The skill illustrates the failure this way:

```
Lead has 20 opens (all 11 months ago). Scores 25/25 on engagement.
Appears as #1. Owner calls; lead has no memory of the brand.
```